**I saw `platform_agent_session_resource_deleted` in our activity log. Did someone delete my whole session?**

That type doesn't report a session deletion. In the Claude API's compliance feed, `GET /v1/compliance/activities`, `platform_agent_session_resource_deleted` records the removal of a resource that was attached to an agent session. Check `resource_id` (for example "resource_01HX...") to learn which resource was removed, and `session_id` (for example "session_01HX...") to learn which session it belonged to. Both are required strings on the `PlatformAgentSessionResourceDeleted` object. Deleting the session itself from the API platform has its own type, `platform_agent_session_deleted`, so search for that one with your `session_id` if you want to know whether the session was deleted.